**Key ownership check for EFS customer keys**

The ownership check is the platform's job when it adds a customer's key for Enterprise Frontier Safeguards (EFS) on Claude Platform. Anthropic does not verify who owns a key, and the owner controls the encryption of that customer's data. Before adding the key, look at the AWS account, Google Cloud project or Azure tenant in the values you received and confirm that it belongs to the customer. Base the confirmation on your own records or on a contact you already trust.